Isabel wants to add a third helper to her market-research agent. She worries that sending only that change will wipe the advisor model she set last month, and she wonders whether listing just the newcomer is enough.

In Claude Managed Agents (beta, header `anthropic-beta: managed-agents-2026-04-01`), when the stored `multiagent` and the update both have type `multiagent_20261001`, the update is merged level by level. Omitted keys keep their stored values, so her `advisor` survives. A `predefined_agents` list that is sent replaces the stored list, so she must name all three helpers (placeholder IDs below).

```json
"multiagent": {
  "type": "multiagent_20261001",
  "subagents": {
    "type": "enabled",
    "predefined_agents": ["SURVEY_ID", "PRICING_ID", "NEW_HELPER_ID"]
  }
}
```

An object sent with a `type` different from the stored one replaces the stored object, and its omitted keys take their defaults. Every object sent needs its `type`, and other validation applies to the merged result.